The rivet-sdk skill is part of the partner-built Zoom plugin in the anthropics/knowledge-work-plugins repository, a Claude plugin for planning, building and debugging Zoom integrations. The skill describes five high-level scenarios for building with Rivet: a Team Chat standup bot with channel intelligence, an ISV (independent software vendor) admin automation service, Video SDK API operations with a recording workflow, an AWS Lambda event receiver deployment, and a multi-tenant event router. Each scenario lists its modules, a numbered flow and two risks.